Anthropic's May 2026 study of Claude Cowork usage found that several of its work categories mapped cleanly onto recognizable knowledge-work functions, meaning work centered on creating and exchanging information. Research and intelligence made up 6.4% of sampled sessions. Data analysis and business intelligence made up 5.8%, sales and revenue operations 4%, and legal and compliance work 1.3%. Each figure is a share of the sessions sampled between May 11 and 31, 2026, not an absolute volume.